About 9.5 minutes had elapsed when a recorded 100-question test of a retrieval augmented generation (RAG) pipeline reached its 89th question, a pace of roughly 6 to 7 seconds each. Those timings came from older Claude 3-era models: Claude 3 Haiku wrote the answers and Claude 3.5 Sonnet graded them. Anyone repeating the test should allow time for it, watch for rate limits tied to their usage tier, and consider skipping it if token usage matters. The test is the end-to-end evaluation in Anthropic's Claude Cookbook RAG guide of July 2, 2024.